Update API Key is a Claude API endpoint that changes an API key that already exists in an organization. It is called with the HTTP method `POST` on the path `/v1/organizations/api_keys/{api_key_id}`, where the placeholder is replaced by the ID of the key being changed. The Claude API reference lists it among its beta endpoints, in the group for organization API keys. A request can carry a new `name`, a new `status`, or both.